**Q: My colleague kicked off a task with Claude in Slack and I want to add something. I figured only she can direct it, so do I start my own thread and tag Claude again?**

You can steer her session yourself. Anyone in the Slack channel can direct a running Claude Tag session, not only the person who started it, by replying in its thread, and you don't have to mention `@Claude` again. Write something like "fold in the vendor quotes from last week's thread too," and the session works that instruction into what is already in progress rather than starting over. The same reply mechanism lets you add context, redirect the approach, or pick up the result later, so a colleague's thread is open for you to continue.